During a short database outage, Priyanka, the on-call engineer for her company's Claude apps gateway, watched the logs fill with warnings. She had already written a filter to hide the ones caused by users who closed a request early. When someone complained about a refused request, she also struggled to tell which model had been asked for.

Claude Code 2.1.334, dated December 1, 2026, improved the Claude apps gateway's logs on all three points. The gateway gave fewer warnings when Postgres or an upstream was down. It gave no warning when a client disconnected before the reply started, which covers the case Priyanka's filter was built for. The audit rows of some refused requests also began to include the model.

That last change applied to some refused requests only, so she shouldn't expect the model in every refusal's audit row.